`claude --continue` and `claude --resume` are the Claude Code commands for resuming a session. Either one reopens the session under its original session ID, and new messages are appended to the existing conversation rather than starting a separate one. This differs from forking, which copies the history into a new ID.

```bash
claude --continue
claude --resume
```